**The Marketplaces tab or page**

Marketplaces is a tab of Plugins & skills, or a separate page, in the Organization settings of a Claude Team or Enterprise organization. It lists the repositories and catalogs that the organization's plugins come from and gives the sync status of each one. Three actions are taken here: re-syncing a marketplace, turning on automatic sync, and removing a source.